A clinic administrator managing a long waitlist hopes the new interview write-ups will settle who gets accepted. One tenant's file also mentions worry about immigration status, and he asks whether the clinic will now handle that too.

The summary produced by the `/legal-clinic:client-intake` skill in Anthropic's claude-for-legal legal-clinic plugin settles neither question. Its closing section, What this summary does NOT do, tells the student: "This summary does not decide whether the clinic takes this case. That's your analysis and [Professor]'s judgment." The summary structures what the client said so that the student's time goes to analysis instead of the write-up.

The immigration concern appears as a cross-practice-area flag, an issue outside the intake's primary area, noted with what the client said that raised it. It is marked "[UNCERTAIN: whether clinic handles this or refers — professor call]". The administrator waits for the professor's decision on both points.